**Three opportunity skills in Zocks Advisor Intelligence compared**

Among the skills in Zocks Advisor Intelligence, a Claude marketplace plugin for financial advisors, three deal with financial opportunities: held-away-radar, next-best-action and tax-opportunity-scan. All three require the Zocks MCP (Model Context Protocol) connection and refuse to run without it. They differ in scope and in what they hand back.

| Skill | Scope | Result |
|---|---|---|
| held-away-radar | The advisor's own recent meetings | A ranked pipeline of held-away asset opportunities |
| next-best-action | A single household, analyzed in depth | The one highest-value next action, with proof of why |
| tax-opportunity-scan | Every analyzed meeting on record for a household | The full tax opportunity picture across two horizons |

Held-away assets are those a client keeps outside the advisor's management. The examples given for held-away-radar are old 401(k)s, outside brokerage accounts, inheritances, business sale proceeds, real estate and spouse assets.

The other two skills both study one household, yet they aim at different outputs. With next-best-action the analysis narrows to a single recommendation. It weighs matters such as unused tax space, a closing Roth conversion window, Social Security, and the sequencing of RMD (required minimum distribution) and IRMAA (income-related monthly adjustment amount) issues.

Breadth is the aim of tax-opportunity-scan, which assembles the whole tax picture for the household. One of its two horizons holds current-year items that have deadlines, for example deferral capacity or a second plan nobody checked.

The time spans drawn on also differ: held-away-radar uses recent meetings, whereas tax-opportunity-scan goes through every analyzed meeting on record.